A team building warehouse inventory software liked a sample program that ships a branch while the agent keeps writing. They plan to reuse it unchanged in a bigger setup with several deployments per request, a spending cap, and a second tool that their own code must answer.

The sample is the Python tutorial client for async tools in Claude Managed Agents (beta, header `managed-agents-2026-04-01`), which let a custom tool run in the background while the client messages the agent. Each planned change breaks one of its three assumptions: a single `deploy` call, no budget, and no other call that waits on you. The tool branch of its event loop matches one name only:

```python
case "agent.custom_tool_use" if event.name == "deploy":
```

A call to their second tool would get no result from this loop, and a call stays open until it has a result. The team needs to extend the client for all three cases.